**Which Claude models a member with several custom roles can use**

A Claude Enterprise member holding two or more custom roles gets every model that any of those roles grants, and for effort level the most generous cap among the roles applies. Haiku models remain available in all cases, since turning them off isn't possible. A model the organization has disabled stays out of reach whatever a role grants, because the ceiling over role-based model access is the organization-level model setting.